# Comparison: video players and screen share players in `@zoom/videosdk-react`

`@zoom/videosdk-react`, whose official GitHub repository is `zoom/videosdk-react`, renders participant video and shared screens with parallel pairs of components. Each pair has a player, which renders a stream, and a required container around the players. The two players take different props.

| | Participant video | Screen share |
|---|---|---|
| Player | `VideoPlayerComponent` | `ScreenSharePlayerComponent` |
| Prop | `user`, a participant object | `userId` |
| Array comes from | `useSessionUsers()` | `useScreenShareUsers()` |
| Container | `VideoPlayerContainerComponent` | `ScreenShareContainerComponent` |

On the screen share side, an entry of the hook's array goes straight into the `userId` prop:

```tsx
const screenshareusers = useScreenShareUsers();

<ScreenSharePlayerComponent userId={screenshareusers[0]} />
```

On the video side, the whole participant is passed. The complete example in the Zoom plugin's React hooks reference (anthropics/knowledge-work-plugins) builds its grid by mapping participants within the container. A `div` tile uses `participant.userId` as its key and pairs the player with `participant.displayName`:

```tsx
const participants = useSessionUsers();

<VideoPlayerContainerComponent className="video-grid">
  {participants.map(participant => (
    <div key={participant.userId} className="video-tile">
      <VideoPlayerComponent user={participant} />
      <div className="participant-name">{participant.displayName}</div>
    </div>
  ))}
</VideoPlayerContainerComponent>
```

That reference credits the React SDK with five key benefits. It says that components accept standard React props, and the grid above passes `className` to its container. It also lists automatic management of participant state, stable references maintained by the hooks, full TypeScript type definitions, and the ability to use the package together with the core SDK, `@zoom/videosdk`.